A LiteLLM gateway that lets in tokens issued to other applications in the same Microsoft Entra tenant is behaving the way it does when the audience setting is missing. For Claude Desktop single sign-on, only tokens meant for the application registered for Claude Desktop should pass. The line that enforces this is mandatory, holds that application's client ID, and belongs under `environment_variables` in `config.yaml`. Its name is `JWT_AUDIENCE`.

```yaml
environment_variables:
  JWT_AUDIENCE: YOUR_CLIENT_ID
```